Agent Skills in Claude Code have full network access. A Skill is a filesystem-based package of instructions and optional scripts that Claude uses when relevant, and in Claude Code it can reach the network to the same extent as any other program on the user's computer. This differs from the Claude API, where Skills can neither make external API calls nor access the internet.